**Is Anthropic's Terraform provider something I report through GitHub, or somewhere else?** *`terraform apply` came back with an API error that I can't explain, and I'd like the maintainers to look at it.*

GitHub is the place. Open an issue at https://github.com/anthropics/terraform-provider-anthropic/issues and put the request ID in it.

You already have that ID. Whenever the API returns an error, the Anthropic Terraform provider reports four things about it: the error message, the error type, the endpoint that was called, and the request ID. Scroll back through the output of the failed run, copy the request ID, and quote it in your report.